**Python SDK: how do I wait for a Claude Message Batch to finish and line the answers up with my inputs? Can I just zip the two lists?**

Don't zip them. Message Batch results can arrive in any order, so match them by `custom_id`, the ID you gave each request. To wait, poll with `retrieve()` until `processing_status` is `"ended"`, then read the results. Here `client` is an `anthropic.Anthropic()` client and `batch` is what `client.messages.batches.create()` returned:

```python
import time

while True:
    batch = client.messages.batches.retrieve(batch.id)
    if batch.processing_status == "ended":
        break
    time.sleep(60)

results = {}
for result in client.messages.batches.results(batch.id):
    results[result.custom_id] = result.result
```

This loop checks once a minute. Afterward, `results` holds each outcome under its `custom_id`, so you can look up any request by ID whatever position it came back in.